**Q: I heard `enumNames` was killed off in MCP. Did SEP-1330 break servers that still send it in elicitation schemas?**

It did not. SEP-1330 (created 2025-08-11, Final status) kept the old shape as `LegacyEnumSchema`, which maintains backwards compatibility during the migration period. Under the proposal, existing implementations that use `enumNames` for display names continue to work until a protocol-wide deprecation strategy is implemented and that schema is removed. The support is therefore temporary: the type is marked for removal in a future version, and `TitledSingleSelectEnumSchema`, which uses `oneOf` with `const` and `title`, is the suggested replacement. SEP-1330 does not reflect changes made after finalization, so the current MCP specification and its changelog give the present status.